**"Admin" sounds like the most powerful key there is. So a Console Admin API key opens the whole Claude Compliance API, correct?**

It opens two parts of it: the Activity Feed and Safety Cases. Nothing else in the Compliance API is within its reach, so chats, files and projects call for a Compliance Access Key instead.

Safety Cases carries a condition as well. The key has to be created while the Safety Cases API is available.

Outside compliance work, the same key (prefix `sk-ant-admin01-...`) serves the Admin API. An organization admin creates it on the Admin keys page in the Claude Console, at `platform.claude.com/keys/admin-keys`.